A developer at a library is writing instructions for an agent that updates records in a desktop cataloging program. He has drafted a paragraph explaining that the agent works on a sandboxed machine, and he worries that his house rules might be overwritten once desktop control is switched on.

When a Claude API request includes the computer use tool, the API generates a system prompt specific to computer use. It resembles the tool use system prompt but starts with:

> You have access to a set of functions you can use to answer the user's question. This includes access to a sandboxed computing environment. You do NOT currently have the ability to inspect files or interact with external resources, except by invoking the below functions.

His cataloging rules survive. As with regular tool use, the `system` parameter is respected and used in constructing the combined system prompt.